A flat-pack furniture seller gets steady complaints about its paper assembly sheets. The web developer would like a rotating view of each cabinet with a short animation of the hinges and drawer runners going in, but there is no 3D artist on staff.

Claude Opus 5.6 suits this job for two reasons. It can build 3D scenes, simulations, and animated explainers, and it can reason about how physical parts fit and work together. It builds these by writing code, so what the developer receives is a program to run and add to the product page. A practical request describes the cabinet's panels and hardware and asks Claude Opus 5.6 to write the code for a 3D scene that animates the assembly order and shows which part joins which.